**Q: After Claude zooms in on part of the screen, should I translate its next click from the zoomed image back to screen coordinates?**

Don't treat those coordinates as relative to the zoomed image. With the Claude API's computer toolset, `computer_toolset_20260801`, coordinates are expressed in the pixel space of the full screenshots you return, and that stays true after a `zoom` call. A `left_click` that follows a zoom still refers to a position in the full screenshot.

The size of those screenshots is your responsibility. They must already fit the model's image limits when you return them. If you shrink a capture to fit, remember that the coordinates refer to the screenshot as you returned it, not to the larger original capture.